**Find, inspect and remove an entry in a Claude Tag Bundle**

An admin who wants to drop one allow or block entry from a Bundle can find it, look at it and delete it with three calls to the Claude Tag API (beta, Claude Enterprise organizations only). The first call's results come in pages, the second yields a single domain entry, and the third removes it. The deleted entry's ID comes back as `bundle_domain_id`, or `BundleDomainID` in Go and C#, `bundleDomainID` in PHP and `bundleDomainId` in Java. Each path below is relative to `https://api.anthropic.com/v1/organizations/claude_tag/bundles/{bundle_id}`.

```http
GET /domains
GET /domains/{domain_id}
DELETE /domains/{domain_id}
```